The run sequence of Anthropic's openshell-policy quickstart with the ops container, the tools container beside the Dockerized NVIDIA OpenShell gateway, is the following:

```sh
scripts/ops make test
scripts/ops make keys && scripts/ops make check
make apply && make image
scripts/ops make openshell-settings
scripts/ops make enforce-check
scripts/ops make dispatcher                 # and, in their own terminals:
OPS_ANT_PROFILE=1 scripts/ops make reviewer
scripts/ops make audit
OPS_ANT_PROFILE=1 scripts/ops make demo
```

`scripts/ops` runs a command inside the container, while `make apply` and `make image` run on the machine itself. The reviewer, audit and demo commands each take their own terminal, and two of them set `OPS_ANT_PROFILE=1` to mount the user's `ant auth login` profile.